Extra waiting on some tasks can be exchanged for a lower bill on Claude Platform. Tasks that fail a cheap, low-effort first pass take the wall-clock time of two runs, because they are attempted again with more effort, while the rest finish after one. The exchange works only when outcomes can be checked, for example by tests, and bad work that the checker approves is never retried. Under those conditions, re-running failures at higher effort costs less than fixing one effort level.